**I asked Claude Code for a really long piece of output, and it stopped partway with an error about an "output token maximum." Can I set that as high as I like?**

You can configure it, but not without limit. The reply hit the largest number of output tokens that the request allowed and was cut off at that point:

```text
API Error: Claude's response exceeded the ... output token maximum. To configure this behavior, set the CLAUDE_CODE_MAX_OUTPUT_TOKENS environment variable.
```

When the message takes this form, the `CLAUDE_CODE_MAX_OUTPUT_TOKENS` environment variable is the control, and its value is capped. Read the wording carefully, because a second form mentions `a request sent without streaming`. That one has a 64,000-token limit, which the variable cannot raise.